**Q: I've been using Claude with my Android calendar, alarms and messages for a while. Any tips for wording requests so it gets things right?**

State what type of action you want and include the relevant details: recipients, dates, times and durations. For alarms, specify AM or PM and any recurring days. For timers, mention what the timer is for, which helps Claude for Android label it. "Start a 20-minute timer for my workout" gives both the duration and the purpose, and "Set an alarm for 7 AM tomorrow" leaves no doubt about the time.

Whatever Claude prepares, always review the content in the destination app, such as your email, messaging or calendar app, before you send or save it.